**Q: The tool is called `code_execution_20260120`, so my March 2026 build of the Anthropic Java SDK should already have it, shouldn't it? Same question for the 20260318 web fetch.**

The dates in the tool versions are earlier than the SDK releases that support them. The Anthropic Java SDK added support for the `code_execution_20260120` tool in version 2.42.0, released on 2026-06-18. Support for the 20260318 version of web fetch arrived in version 2.45.0 on 2026-06-29. The March 2026 releases, such as 2.16.0 through 2.19.0, predate both. Upgrade to 2.42.0 for the code execution tool alone, or to 2.45.0 or later to have both.